An amateur astronomer emails the author of a stargazing planner: "Your app forgot me, and I didn't touch anything in it." The logs show that renewing her Claude login failed with `invalid_grant`, and the author wants to know what to ask her.

With Sign in with Claude (beta, subject to change), two things a user does on claude.ai can cause that refresh error. She might have unlinked the planner, which is done in **Settings > Account** under **External apps you signed in to with Claude**, or she might have clicked **Log out of all devices**. An expired or replaced refresh token gets the same error, so she may have done neither.

In every case the planner treats her as signed out and sends her to sign in again with offline access. If it keeps tokens per device, she starts that sign-in, because it ends her other devices' tokens.